**Q: New to agents here. If a tool result contains hidden instructions, does Claude Code's auto mode do anything about it?**

That kind of attack is called prompt injection: an attempt to force the agent to deviate from the user's instructions. According to Anthropic, the auto mode classifier in Claude Code adds an additional layer of defense against it. Two checks apply when auto mode is running. Tool results are scanned by probes for potentially malicious instructions, and auto mode checks that the actions Claude takes are aligned with what the user intended. Anthropic describes the combination as a defense-in-depth approach, and it tested auto mode against an unguarded model to illustrate the effect.